# Handover Questions: Taking Over a Service That Calls Claude Sonnet 4.6 on Amazon Bedrock

**The model string in our config starts with `global.anthropic.`. Is that a mistake?**
No. Amazon Bedrock uses its own style of model ID, and there Claude Sonnet 4.6 is `global.anthropic.claude-sonnet-4-6`. Bedrock serves it from the `bedrock-runtime` endpoint, which covers the InvokeModel and Converse APIs.

**If we move off Bedrock, what does the string become?**
It shortens to `claude-sonnet-4-6`. That ID applies on the Claude API, Microsoft Foundry, Claude Platform on AWS, and both offerings of Claude Models on Google Cloud (Google managed and Anthropic managed). Claude Platform on AWS takes the short ID even though it has AWS in its name.

**Is the model about to be switched off?**
Its lifecycle status is "Active (legacy)", so it can still be called. Retirement will not happen before February 17, 2027. That date is the earliest possibility, not a scheduled shutdown day.

**Then why does our backlog contain a migration ticket?**
Claude Sonnet 4.6 was released on February 17, 2026, and Claude Sonnet 5.6 has since become the current Sonnet model. Anthropic suggests considering a move to Claude Sonnet 5.6 and publishes a migration guide that explains what changes between the two.

**How recent is the model's knowledge?**
Two dates describe it. The reliable knowledge cutoff for Claude Sonnet 4.6 is August 2025, which marks the point through which its knowledge is most extensive and reliable. Its training data cutoff is later, January 2026. Quote the August 2025 date when a colleague asks how far the model's knowledge can be relied on.